A developer building a hiking-trip planner in Java has written a weather lookup class and registered it as a tool, meaning a function that Claude can ask the application to run. The class has a field called `location`, but nothing says what format it expects or when the lookup applies. She has been pasting those explanations into every user message.

The Anthropic Java SDK derives a JSON schema from the tool class, and two annotations put the explanations in that schema. `@JsonClassDescription` goes on the class and details when and how to use the tool. `@JsonPropertyDescription` goes on a single parameter and describes it in detail.

```java
import com.fasterxml.jackson.annotation.JsonClassDescription;
import com.fasterxml.jackson.annotation.JsonPropertyDescription;

@JsonClassDescription("Get the weather in a given location")
static class GetWeather {

    @JsonPropertyDescription("The city and state, e.g. San Francisco, CA")
    public String location;
}
```

She adds the class with `addTool(GetWeather.class)` on the beta `MessageCreateParams` builder.